A log entry for each Claude Messages API call can be filled from the response itself. The identifier, such as `msg_018gCsTGsXkYJVqYPxTgDHBU`, is in `id`. The model name, such as `claude-opus-5-6`, is in `model`. The reason that generation ended, such as `"end_turn"`, is in `stop_reason`, next to `stop_sequence`. Token counts are in `usage`, split into `input_tokens` and `output_tokens`. The object also has `type` set to `"message"`, `role` set to `"assistant"`, and the reply blocks in `content`.